**Q: I'm new to Claude Enterprise MCP tunnels. Can I name a route `Docs_MCP` and point it at `https://docs-mcp.example.corp/mcp`?**

Neither value follows the rules. A route pairs a name with the internal URL of a server, and the tunnel stack needs one route at minimum. Names are limited to lowercase letters, digits, and hyphens, so `docs-mcp` works and `Docs_MCP` doesn't.

The URL takes the form `scheme://host:port` and carries no path, so add the port and remove `/mcp`. A valid pair in the Helm `values.yaml` looks like this:

```yaml
gateway:
  config:
    routes:
      docs: http://docs-mcp.example.corp:8080
```

If you keep the `https://` scheme, there is one more requirement: the settings of the stack's proxy need either `include_system_cas` or a mounted `ca_file`.